**Q: How do I tell the Zoom API when a recurring series should stop? Can I give a count, or does it have to be a date?**

A: Either works in the examples from the Zoom plugin's Meeting Automation guide, part of Anthropic's knowledge-work-plugins repository. Both options are fields of the `recurrence` object that you send when creating a recurring meeting with `type: 8`. The daily example stops after a number of occurrences by setting `end_times`. The weekly example stops on a date by setting `end_date_time`. Each example uses only one of the two fields.

```javascript
// Daily example: ends after a count
recurrence: {
  type: 1,
  repeat_interval: 1,
  end_times: 90  // 90 occurrences
}

// Weekly example: ends on a date
recurrence: {
  type: 2,
  repeat_interval: 1,
  weekly_days: '2,4',
  end_date_time: '2024-12-31T00:00:00Z'
}
```